**`is_enabled` on a spend limit**

`is_enabled` is a read-only boolean on the Claude API's `spend_limit` object. It is `false` in one case: on the `organization` limit, when extra usage is switched off for the organization. In that state the limit's `amount` is kept, and it applies again once extra usage is switched back on. For all other limits, `is_enabled` is always `true`.